After every call with his largest client, an account manager named Yusuf updates a running notes file so he can brief Claude next time on what was decided and what is still pending. Maintaining the file has become a chore.

A project in Claude Cowork, a workspace tied to one stream of work, has memory that does this job. Project memory is what Claude learns from the conversations held inside the project. It builds up over time, and Yusuf doesn't write it. Once he creates a project for the client and does his meeting prep and follow-ups inside it, every conversation adds to what Claude knows about that work. The next task then opens with the client's situation, last week's decisions and the open items already in hand. The memory comes from conversations inside the project, so that is where the client work needs to happen.